Direct R2V multi-ref is the QuickDesign skill's cheaper path for UGC (user-generated-content style) video where an avatar interacts with a product. The avatar and the product are passed as two separate `--reference-image` flags, and Seedance reference-to-video (R2V) composes the interaction during generation. The skill, part of anthropics/claude-plugins-community, notes the risk: nobody sees the composition until the video lands, and the segment is wasted if the avatar is not holding the product naturally.